A former member has written to a chain of gyms asking for a copy of everything it holds about him. Lena, the paralegal who opens such letters, has to work out the steps and prepare an answer.

For this she can turn to `dsar-response`, a component of the Privacy Legal plugin on the Claude marketplace. It walks through a Data Subject Access Request (DSAR) and drafts the response. The steps named in the listing include verifying identity, locating data system by system, and assessing exemptions. Lena would thus confirm who is asking, go through each of the gym's systems in turn, and consider which exemptions apply. The component isn't limited to access requests: had the former member asked for deletion, portability or correction, `dsar-response` would cover that request too.